When someone in a Claude Enterprise organization has a request stopped before the model receives it and sees an explanation written by the organization's security server, that is how a denial works under inference hooks. The hooks wait for the server's allow or deny verdict before inference starts. On a deny, the model never gets the request, and the sender sees the reason supplied by the server.